On the afternoon before a release, a tech lead at a logistics firm holds a security fix that passes every test, yet she is unsure whether an attacker could still get around it. Anthropic's guide "Using LLMs to secure source code" (May 27, 2026), which describes securing code with Claude Opus, recommends an adversarial check before shipping a patch. She starts a new discovery agent, the kind of model agent that looks for vulnerabilities in source code, and has it probe the patch as an attacker would. The purpose is to confirm that the patch is comprehensive. In the guide's ladder of patch checks this step is called re-attack, and it is the one that catches incomplete patches.